The claims in a decoded GitHub Actions identity token describe the workflow run that requested it. Under Workload Identity Federation for the Claude API, an Anthropic federation rule matches against them to determine which runs can authenticate. The `aud` claim holds the audience chosen when the token was requested. A token from a push to `main` looks like this:

```json
{
  "iss": "https://token.actions.githubusercontent.com",
  "sub": "repo:your-org/your-repo:ref:refs/heads/main",
  "aud": "https://api.anthropic.com",
  "repository": "your-org/your-repo",
  "repository_owner": "your-org",
  "ref": "refs/heads/main",
  "sha": "abc123...",
  "workflow": "CI",
  "actor": "octocat",
  "event_name": "push"
}
```